**Message thread lifetime versus async call duration**

Message threads, a beta feature of the Claude Messages API enabled by the `thread` field on `POST /v1/messages`, keep a conversation on the server only briefly: a thread expires 5 minutes after its last request. An async tool call that takes minutes can still be running at that point. Its output, sent afterward as a late result in a continue request, then gets a 404 error. The fix is a replay, meaning a new create request that carries the full conversation from your own copy.